Having no repetitions to list for one variant does not make an eval row invalid in a hillclimb report (claude-api skill, state schema v2), because that variant's array may be empty:

```json
{
  "id": "case-17",
  "prompt": "Summarize the release plan.",
  "results": { "baseline": [{ "scores": { "accuracy": 1 } }], "v1": [] }
}
```

The three keys shown are the required ones: a string `id`, a string `prompt`, and a `results` map from variant id to `RepResult[]`. Together they form the mandatory core of the `Example` type.